**I run candidate debriefs for the same role pretty much every week, and I'm tired of re-explaining the rubric to Cowork each time. Is there a better setup?**

Create a Claude Cowork project from the role folder. For a one-off debrief, pointing Cowork at a working folder that holds the scorecards, competency rubric and interview plan is enough. When debriefs come around weekly, a project built from the role's folder keeps the rubric and your instructions attached, so they carry over from one debrief to the next.

For a senior PM opening, for instance, you would make the project from the folder for that role, such as `Hiring / Senior-PM-Growth`.